Error 3001, Session_Join_Failed, is what the Zoom Video SDK for Windows reports when a session join fails, and the Zoom plugin's "Common Issues" guide gives its cause as an invalid JWT token or session name. The guide's fix has three steps. First, verify that the JWT token is valid and has not expired. Second, check that the session name matches the token. Third, ensure the token carries the correct role, either host or attendee.